Effort is the parameter that steers thinking depth on Claude Sonnet 5.6, and its default on the Claude API is `medium`. It works together with adaptive thinking, a mode in which the model chooses how much to think. On Sonnet 5.6 that mode is always on. Extended thinking is a different mechanism: it is the manual `budget_tokens` mode found on earlier models.